**I've added the route on our Claude Enterprise MCP tunnel. What do I hand our Owner, and what do they click in claude.ai?**

Send the Owner (Owner or Primary Owner) the connector URL, the authentication settings to pick, and any OAuth client ID. The standard steps are:

1. Open **Organization settings > Connectors** and click **Add** or **Add connector**.
2. Select the custom connector option, and choose **Web** if asked for a type.
3. Enter the URL, check or enter the name, and choose the authentication settings.
4. Keep **Tunnel OAuth configuration** off and click **Add**.

A tool call through the tunnel confirms the route works. If the authorization server is internal or its source-IP allowlist blocks Anthropic, these steps apply only when it has a route and split metadata.